**What happens to a queued message when the turn limit is hit**

A user message waiting in the queue is neither dropped nor squeezed into the final model call when a Claude Agent SDK turn ends at its limit. It remains in the queue, after which Claude Code opens a fresh turn for it with the count reset. This describes streaming input sessions, and the limit in question is the max-turns option: `maxTurns` for TypeScript, `max_turns` for Python.